**There's an entry about expired credits in our Invoice history in the Console. Were we actually billed because our Claude API credits ran out of time?**

No, that entry isn't a charge. The Console's Invoice history section, which users with the Admin or Billing role can open, lists more than the invoices for your Claude API usage. Expired credit grants also appear there, even though they aren't charges. When you reconcile Invoice history against your card or bank statement, leave the expired credit grant entries out of the comparison, since they don't represent money that Anthropic billed to you.